**Won't enough rounds of iteration wash out flaws in an eval? I assumed that hillclimbing a Claude prompt for many rounds would average away the noise.**

It works the other way. Hillclimbing means repeatedly changing your prompt or configuration and keeping whatever scores higher on the eval. If the eval is broken, each round follows the same bad signal, so the misdirection gets multiplied. Suppose the grader accepts answers that are clearly wrong: your rounds can push the prompt toward that quirk, and the score climbs while the real behavior of your Claude application doesn't get better. You will have "improved" an artifact of the eval and have nothing real to ship. Check the eval's soundness before round 1.